Application code that never mentions `temperature`, `top_p`, or `top_k` can still end up sending those sampling parameters to the Claude API, because a framework or client library might fill them in. That matters on Claude Haiku 4.5, Claude Sonnet 4.5, Claude Opus 4.5, Claude Sonnet 4.6, Claude Opus 4.6, and Claude Opus 3 (available on request). If a value supplied by the library is non-default, the generated text might lack Anthropic's text watermark, the mark that supported Claude models put on their output.